**Limiting Zoom breakout rooms to 10 users each**

Ten users per room is the cap chosen in the Zoom plugin's breakout rooms example (anthropics/knowledge-work-plugins) for the Zoom Windows Meeting SDK. Setting it takes two assignments on the `BOOption` settings struct, which is then passed to the Creator interface's `SetBOOption`. The number itself goes in `nUserConfigMaxRoomUserLimits`, and the example turns the limit on by setting `IsUserConfigMaxRoomUserLimitsEnabled` to `true`.

```cpp
BOOption option;
option.IsUserConfigMaxRoomUserLimitsEnabled = true;
option.nUserConfigMaxRoomUserLimits = 10;
bool success = creator->SetBOOption(option);
```